**What's the max number of tools one MCP server can expose to Claude Code?**

There's no set number. Claude Code places no fixed cap on how many tools a single MCP (Model Context Protocol) server can offer. In practice, what bounds you is the budget of your context window.

Tool search helps with that budget. It's on by default and defers tool definitions until Claude needs them, so a session begins with only tool names and server instructions loaded. Tools that aren't deferred load upfront instead, which happens, for example, when tool search is off or on a Microsoft Foundry deployment hosted on Azure, where tool search isn't supported.